With the edit saved, the next goal in keeping a Claude Enterprise MCP tunnel serving on one Docker Compose host is a working proxy in a second Compose project. These commands, run in the deployment directory, store the current and new project names, launch `mcp-proxy` under the new name, wait five seconds, and print its log:

```bash
OLD=$(docker compose config | sed -n 's/^name: //p'); NEW=mcp-tunnel-$(date +%s)
docker compose -p "$NEW" up -d mcp-proxy && sleep 5 && docker compose -p "$NEW" logs mcp-proxy
```

A log without `mcp-proxy listening` means you must not proceed to the tunnel client. In the no-gap change procedure, this is the step named "Start the new proxy".